# Finding cancelled seat tier downgrades in the Compliance API

When seat tier downgrades have been scheduled and are then called off, the cancellation gets its own entry in the Compliance API activity feed for the authenticated tenant. Its type is `seat_tier_changes_cancelled`; the name says "changes", and the event it describes is the cancelling of scheduled downgrades. To retrieve only these entries:

```
GET /v1/compliance/activities?activity_types[]=seat_tier_changes_cancelled
```

A page may hold fewer than `limit` activities while `has_more` is still `true`.